**Q: Our whole team already works in Google Cloud. If we adopt Claude Models on Google Cloud (Anthropic managed), access and payment go through Google's systems, correct?**

Correct. With Claude Models on Google Cloud (Anthropic managed), Google Cloud IAM, the platform's access control, decides who can use Claude, and charges are handled by Google Cloud Marketplace. According to Anthropic, a team that already runs on Google Cloud therefore uses Claude through the access and billing it has. The service behind those controls is the Claude API, operated by Anthropic and reached through your Google Cloud project. Subscribing to the Marketplace listing does create a separate Anthropic organization for that project.